**Q: Our users already have Google accounts and some use gcloud. How do they log in so that Claude Desktop on 3P can reach Claude Models on Google Cloud (Anthropic managed)?**

Use the gcloud sign-in method. Install the gcloud CLI on every device, then have each person run this in a terminal and sign in when the browser window opens:

```bash
gcloud auth application-default login
```

That command stores the user's Application Default Credentials on the device. Claude Desktop on 3P picks them up when the app is configured with no credentials file path. The sign-in can expire. Once it does, the user runs the same command again to get fresh credentials.